`rtms.Client.initialize()` starts the class-based approach of Zoom's `@zoom/rtms` SDK, which the partner-built Zoom plugin's RTMS SDK quickstart (anthropics/knowledge-work-plugins) describes for applications needing multiple concurrent connections. It is called once. After that, the app creates as many `rtms.Client` instances as it needs, gives each its own data callbacks and joins each to a different meeting.

```javascript
rtms.Client.initialize();

const client1 = new rtms.Client();
const client2 = new rtms.Client();

client1.onTranscriptData((data, ts, meta) => {
  console.log(`[Meeting 1] ${meta.userName}: ${data.toString('utf8')}`);
});
client2.onTranscriptData((data, ts, meta) => {
  console.log(`[Meeting 2] ${meta.userName}: ${data.toString('utf8')}`);
});

client1.join(meeting1Payload);
client2.join(meeting2Payload);
```